A bike-share operator's support dashboard has a dropdown of models copied from its Managed Agents setup on Amazon Bedrock. Now a developer is reusing that dropdown for a one-shot ticket tagger that should answer fast and cheaply through the Messages API on Amazon Bedrock.

The tagger needs the effort parameter, which controls how many tokens Claude spends; `low` suits simple, speed-sensitive work. In the Python SDK it is this argument to `client.messages.create`:

```python
output_config={"effort": "low"}
```

The dropdown needs rebuilding, because the Messages API on Amazon Bedrock lists effort for 11 models, fewer than the 17 that Managed Agents lists there. The 11 are Claude Fable 5.1 and 5; Claude Mythos 5.1 and 5; Claude Opus 5.5, 5, 4.8 and 4.7; Claude Sonnet 5.5 and 5; and Claude Haiku 5.5.